To get property descriptions into a tool's output schema, a developer writing a Model Context Protocol (MCP) server in Rust with the `rmcp` crate adds `///` doc comments to the fields of the output struct. In the `Forecast` struct below, the `latitude` property ends up described as "Latitude the forecast is for." What carries both the struct's shape and those comments into the advertised schema is the `JsonSchema` derive, written together with `Debug` and `Serialize`.

```rust
#[derive(Debug, Serialize, JsonSchema)]
pub struct Forecast {
    /// Latitude the forecast is for.
    latitude: f32,
    /// Longitude the forecast is for.
    longitude: f32,
    /// The forecast periods, soonest first.
    periods: Vec<Period>,
}
```